**Q: Am I right that in Allotrope output the peaks and computed values each need their own ID, not only the measurements?**

Yes. According to the field classification guide in the instrument-data-to-allotrope skill (Anthropic's Bio-Research plugin), Allotrope Simple Model (ASM) output should assign unique IDs to measurements, peaks, regions and calculated values. The guide asks for a consistent naming pattern and gives `INSTRUMENT_TYPE_TEST_ID_N` as an example. With those IDs in place, you get bidirectional traversal, meaning you can trace in either direction: start from a calculated value and reach the raw data behind it, or start from raw data and find every value derived from it.